**The OAuth Client Credentials extension for MCP**

`io.modelcontextprotocol/oauth-client-credentials` is the identifier of the OAuth Client Credentials extension for the Model Context Protocol (MCP). The extension brings the OAuth 2.0 client credentials flow, defined in RFC 6749, section 4.4, into MCP. Its purpose is machine-to-machine authentication: an automated system can connect to an MCP server without a user interactively authorizing the connection.